**Sample conciseness prompt and closing reminder for Claude Opus 5**

A brief conciseness instruction is effective at shortening Claude Opus 5 responses. This example suits a user-facing multi-turn product:

```text
Keep responses focused, brief, and concise. Keep disclaimers and caveats short, and spend most of the response on the main answer. When asked to explain something, give a high-level summary unless an in-depth explanation is specifically requested.
```

If the system prompt is long, pair the instruction with a short reminder placed near the end:

```text
<tone_preference>
Keep outputs reasonably concise.
</tone_preference>
```